**Code review: an incomplete LangChain XML agent chain for Claude**

A developer submits this Python chain, modelled on the Claude Cookbook RAG agent tutorial of March 14, 2024 (langchain 0.1.11). Here `prompt` is `hwchase17/xml-agent-convo` from LangChain hub, `llm` is a `ChatAnthropic` object, `tools` is a list of LangChain tools, and `convert_intermediate_steps` is the helper that renders earlier tool calls and their results as XML.

```python
agent = (
    {
        "input": lambda x: x["input"],
        "agent_scratchpad": lambda x: convert_intermediate_steps(x["intermediate_steps"]),
    }
    | prompt.partial(tools=tools)
    | llm
)
```

**Comment 1: the conversation is dropped.** The mapping lacks `chat_history`. Without that entry, tool usage has no context of previous interactions.

**Comment 2: tools are passed as objects.** The prompt needs a string in which every line reads `tool_name: tool_description`. Add `convert_tools` and pass its return value to `prompt.partial`.

**Comment 3: nothing says when to stop.** The tutorial binds two stop strings, the closing tags `</tool_input>` and `</final_answer>`, to tell the LLM where to end its generation.

**Comment 4: the output is never parsed.** The last stage should be `XMLAgentOutputParser`, which lives in `langchain.agents.output_parsers`.

The revised LangChain Expression Language (LCEL) pipeline matches the tutorial:

```python
from langchain.agents.output_parsers import XMLAgentOutputParser

def convert_tools(tools):
    return "\n".join([f"{tool.name}: {tool.description}" for tool in tools])

agent = (
    {
        "input": lambda x: x["input"],
        "chat_history": lambda x: x["chat_history"],
        "agent_scratchpad": lambda x: convert_intermediate_steps(x["intermediate_steps"]),
    }
    | prompt.partial(tools=convert_tools(tools))
    | llm.bind(stop=["</tool_input>", "</final_answer>"])
    | XMLAgentOutputParser()
)
```